A client calling `https://auth.claude.com/v1/oauth/token` for signing in with Claude, in beta, has three supported authentication methods, `private_key_jwt`, `client_secret_post` and `none`, found under `token_endpoint_auth_methods_supported`. For signing at that endpoint, the supported algorithms are `RS256`, `RS384`, `RS512`, `PS256`, `PS384`, `PS512`, `ES256`, `ES384`, `ES512`, `ML-DSA-44`, `ML-DSA-65` and `ML-DSA-87`. The discovery document publishes those algorithms as `token_endpoint_auth_signing_alg_values_supported`.